Section 10.1.4, "Future Use of Stored Specimens and Data", of the FDA/NIH clinical protocol template in Anthropic's clinical-trial-protocol skill (anthropics/healthcare repository) applies when intended specimens or residual specimens are retained after the study is complete. In that case the protocol should include the provisions for consent and the options available for a participant to agree to future use of their specimens, images, audio recordings or video recordings.